Friday's installation at a museum's digital collections team went badly. The developer was connecting Claude to the catalog service, the setup has to be redone, and an earlier attempt left behind a certificate authority (CA) that nothing relies on.

MCP tunnels in Claude Enterprise provide a repair for each of these leftovers, grouped as Setup repairs. One repair is running setup again, which fits the botched installation. The other is revoking a CA that is unused, which fits the abandoned one. The developer confirms that the CA really is unused, since that is the case the repair is meant for.

Neighboring problems have their own procedures. A wrong domain or ID that setup stored is fixed by correcting that value, and an unexplained symptom or error is matched to its fix through Troubleshooting.